# Architecture decision record: agents for the catalog audit

**Status:** accepted. **Platform:** Claude Managed Agents (beta) on the Claude API, Python SDK. Amazon Bedrock was excluded because it lacks the `multiagent_20261001` type.

## Context

A lead agent audits product listings in bulk. Its `multiagent` block offers three settings, each switched separately: `workflows` for dynamic workflows (programs the agent writes to run many agents), `subagents` for delegating to listed or self-defined agents, and `advisor` for an advisor model. Left unspecified, the first two are on and the third is off.

## Decision

```python
listing_reader = client.beta.agents.create(
    name="listing-reader",
    model="claude-haiku-5-5",
    tools=[{"type": "agent_toolset_20260401"}],
)

lead_agent = client.beta.agents.create(
    name="catalog-lead",
    model="claude-opus-5-6",
    tools=[{"type": "agent_toolset_20260401"}],
    multiagent={
        "type": "multiagent_20261001",
        "workflows": {
            "type": "enabled",
            "predefined_agents": [{"type": "agent", "id": listing_reader.id}],
        },
        "subagents": {"type": "disabled"},
    },
)
```

## Reasons

1. We want all hand-offs to go through runs. Enabling `workflows` does not turn delegation off, so `subagents` is disabled explicitly.
2. We want `claude-haiku-5-5` available for reading. With an empty list, a workflow defines every agent inline, and inline agents take the lead's model, here `claude-opus-5-6`. Creating the reader in advance and listing it is the way to give a run another model.
3. `advisor` is omitted and so stays disabled.

## Consequences

A run may use the listed reader, inline agents, or both. The reader must have no `multiagent` block, since an agent with one cannot appear in another agent's lists. Room remains for growth: `workflows.predefined_agents` accepts up to 20 agents, and `subagents.predefined_agents` has a separate limit of 20. Should the lead need to list itself, the entry is `{"type": "self"}`, which is returned on reads as the lead's `id` and `version`.